A tool call and then its result, visible in a Claude Console session, are the proof that an MCP tunnel built with the Claude Platform quickstart (research preview) carries requests all the way to the private server. The sample MCP server offers one tool, `hello`, which says hello to someone. To exercise it, create the session with the tunneled server attached and ask: "Use the hello tool to greet tunnel."